Six hundred lines of hand-written loop code keep a museum's catalog-cleanup script going: ask Claude, run a command, paste the output back, repeat. The developer wants to retire it and run the replacement on the museum's own servers, but wonders whether he must first build a version on Anthropic's side.

Claude Managed Agents replaces that loop by running Claude as an autonomous agent. The working pattern has three steps: define an agent, start a session, and exchange events with the agent while it works. For the museum, that means one cleanup agent and a session for each batch of records.

He can skip the detour. Self-hosted Managed Agents, where you run the service and the sandboxes yourself, does not require using the Anthropic-hosted service beforehand. He does need to request access from his Anthropic account team.